Months after wiring up a meeting-notes assistant, an IT administrator at a law firm wonders whether Zoom has added or changed any of the tools his assistant can call. He looks for a Zoom helper tool that would report the list and finds none.

According to the tool reference in the Zoom plugin from the anthropics/knowledge-work-plugins repository, no dedicated Zoom utility tool handles discovery. The Zoom MCP servers are discovered through the MCP protocol's own `tools/list` call. Its live response is the authoritative source for which tools currently exist and what their schemas look like. Whenever he needs to confirm whether the tool list has changed, the administrator re-runs `tools/list` against the server and works from what comes back.